**Decision Guide: When to Use client-review and Where Topics Belong**

The client-review skill belongs to the meeting-prep-agent plugin in Anthropic's anthropics/financial-services repository and prepares wealth-management client review meetings.

**Is this the right occasion?** The skill is intended for use before a quarterly review, an annual checkup or an ad-hoc client meeting.

**What wording invokes it?** Five trigger phrases are listed: "client review", "meeting prep for [client]", "quarterly review", "prep for [client name]" and "client meeting". The bracketed parts stand for the client.

**Where does a topic fit in the agenda?** The skill has Claude generate an agenda of five timed parts, and each subject has its place.

- Macro context and outlook go in the market overview, which takes 2-3 minutes.
- How the portfolio did, and why, goes in portfolio performance, which takes 5 minutes.
- Whether rebalancing is needed goes in the allocation review, also 5 minutes.
- The client's own circumstances go in planning updates, which take 5-10 minutes.
- What will be done before the next meeting goes in action items, the closing 5 minutes.

**What counts as a planning update?** The skill lists four subjects. Life changes come first, meaning job, health, family, home or education. The others are changing income needs, tax situation updates and estate planning updates. A client who has changed jobs or moved house would raise that in this part, as would a client whose income needs are shifting.

**How long is the whole agenda?** Adding the five allotments gives between 22 and 28 minutes.